**`core.frame_composer` frame helpers**

`core.frame_composer` is the module of Anthropic's slack-gif-creator skill that holds convenience functions for common needs when making frames for Slack GIFs. It has five helpers: two create backgrounds, one solid and one a vertical gradient, and three draw a circle, simple text or a 5-pointed star:

```python
from core.frame_composer import (
    create_blank_frame,         # Solid color background
    create_gradient_background,  # Vertical gradient
    draw_circle,                # Helper for circles
    draw_text,                  # Simple text rendering
    draw_star                   # 5-pointed star
)
```